Someone who sees a notice after an idle compaction in Claude Code and wants to stop the behavior gets instructions in the notice itself, starting with release 2.1.302. That release also supplied the control for it, which works in both directions, off and back on. The control lives in `/config`, in a row labeled `Idle compaction`.